A department head decides that Claude should work from documents only and leave inboxes alone. The administrator unticks the two mail boxes on the setup form, yet an engineer finds the next day that Claude still summarizes his email.

For the Microsoft 365 connector in Claude Desktop, clearing a **Default** read permission under **Access** on the **Microsoft 365** card of the Claude for Government Config page does not stop Claude from reading that content. Microsoft Entra grants every permission approved for the application, whether it was requested or not. There are two real fixes. The administrator can revoke every permission that reads the content, which for mail means `Mail.Read`, `Mail.Read.Shared` and also a `ReadWrite` permission such as `Mail.ReadWrite`. Alternatively, the administrator can give a group less read access.